Windsor.ai for E-commerce is a Claude marketplace plugin that makes changes as well as reports. Its listing says it can update Shopify products and inventory, fulfill orders, create and end discounts, and manage collections and tags. The listing also says the plugin can update Amazon listings and prices and update WooCommerce.